The admin role in a Claude Console organization and an Apple Developer Team ID are both needed by whoever configures an iOS or macOS app to call the Claude API directly as a verified installation. The Xcode project needs a change too: the app target gets a new capability on its **Signing & Capabilities** settings. The capability is named **App Attest**, after the Apple service that this authentication method uses.